**Connector off, or labels not blocked, after adding a label list**

Two symptoms can follow a new sensitivity label list on the local Microsoft 365 connector in Claude Desktop. If the connector stays off, the list may be invalid, and the connector remains off until the list is corrected. If Claude still reads labeled content and a managed device displays no error, the list may be misplaced or the field name `sensitivityLabels` may be misspelled, which leaves everything unblocked. Both problems are described in the file `main.log`, found in Claude Desktop's logs directory.